To cut the wait on the first lookup of the day, the developer of a car-parts counter assistant clones a production request and sets its output limit to zero. The production request streams, forces a catalog tool, asks for formatted output and uses adaptive thinking. Which fields survive?

This is a Claude API cache pre-warm with `max_tokens: 0`. Keep the `thinking` and `effort` values, which are rendered into the prompt and affect cache matching. Drop `stream: true`, `output_config.format` and a `tool_choice` of `{"type":"tool"}` or `{"type":"any"}`, since each is rejected with `invalid_request_error`. In the Python SDK:

```python
client.messages.create(
    model="claude-opus-5-6",
    max_tokens=0,
    thinking={"type": "adaptive"},      # same as production
    output_config={"effort": "high"},   # effort kept, format removed
    tools=TOOLS,
    system=[{
        "type": "text",
        "text": SYSTEM_PROMPT,
        "cache_control": {"type": "ephemeral"},
    }],
    messages=[{"role": "user", "content": "warmup"}],
)
```

The breakpoint on the last system block caches the tools and system prompt together.